The system prompt is where conversation-wide steering of adaptive thinking goes, since a line placed there applies to every turn. Adaptive thinking is the Claude Platform feature in which Claude determines per request whether and how long to think. When Claude still thinks too little at the effort level you chose, this line asks for more:

```text
This task involves multistep reasoning. Think carefully before responding.
```